Hana leads trust operations at a tutoring marketplace built on the Claude API. She wants her server notified when an enforcement action on a user profile opens or resolves, and she would like to set this up from a terminal.

One curl call creates an organization webhook endpoint, an HTTPS URL that receives the chosen events:

```bash
curl https://api.anthropic.com/v1/organizations/webhooks \
    -H 'Content-Type: application/json' \
    -H 'anthropic-version: 2026-10-21' \
    -H 'anthropic-beta: webhooks-2026-10-07' \
    -H "Authorization: Bearer $ANTHROPIC_API_KEY" \
    -d '{
          "enabled_events": [
            "user_profile.enforcement_action_opened",
            "user_profile.enforcement_action_resolved"
          ],
          "url": "https://example.com/anthropic-webhooks",
          "name": "Enforcement actions"
        }'
```

Hana swaps in her own `url` and stores the returned `signing_secret`, which no read returns. The feature is in beta: omitting the `anthropic-beta` header gives `404`, as do requests before Anthropic turns it on for her organization. It is unavailable with HIPAA readiness enabled.